Hana maintains a bot for a community theater's remote rehearsals. This week the director locked the session, and she needs to find where her C++ code learns that a secret is required, or that the one it gave was rejected. In the Zoom plugin's Linux example for the Zoom Video SDK, "Session Join Pattern", the `BotDelegate` class overrides two password callbacks from the delegate interface `IZoomVideoSDKDelegate`:

```cpp
virtual void onSessionNeedPassword(IZoomVideoSDKPasswordHandler* handler) override;
virtual void onSessionPasswordWrong(IZoomVideoSDKPasswordHandler* handler) override;
```

`onSessionNeedPassword` covers a session that needs a password, and `onSessionPasswordWrong` covers a wrong one. Both receive the same single argument, an `IZoomVideoSDKPasswordHandler*`. Hana also notices that the example's `BotDelegate.h` lists both names twice: once under its "Password events" comment, and again with empty bodies among the minimal stubs further down.